The `/process-letter` command of the Investment Banking plugin in anthropics/financial-services, an Anthropic GitHub repository, declares this argument hint in its front matter:

```yaml
argument-hint: "[IOI or final bid]"
```

Its instructions cover two cases. When the user specifies a letter type, Claude is told to use it, and the types named are IOI, final bid and management meeting invite. When no type is given, Claude is told to ask the user what stage the process is in. The hint shows two of the three types and leaves out the management meeting invite.